**TRES Finance rollups are non-destructive**

A rollup in TRES Finance aggregates repetitive sub-transactions into a single entry per interval, daily or monthly, without deleting anything. According to the tres-rollup-rules skill in the TRES Finance plugin for Claude Code, the operation is non-destructive: the original raw sub-transactions are always preserved. They stay visible after aggregation and can be viewed in the **Rollup Breakdown** report.